**Why tool-use IDs stop lining up after a subagent resumes**

In the TypeScript Agent SDK, resuming a subagent through a tool call splits two identifiers apart. Its task events report the `tool_use_id` of the call that resumed it. Its messages still report, as `parent_tool_use_id`, the call that originally launched it. Code that joins messages to task events on those two fields therefore finds no match after a resume. The reliable join compares the event's `task_id` with the message's `agent_id`, available from Agent SDK v0.3.292.

```typescript
// taskId holds the task_id taken from a task event
const sameSubagent = message.type === "assistant" && message.agent_id === taskId;
```